**Q: How fast does my bridge have to respond to Linear's Agent Platform before the session is marked failed?**

Within 10 seconds of receiving the `AgentSessionEvent`, the event Linear sends the bridge. In that window the bridge must post some `agentActivity` back to Linear, or Linear marks the session failed. A minimal activity is enough:

```
{type: "thought"}
```

The Linear × Claude Managed Agents quickstart in anthropics/claude-quickstarts (`managed-agents/linear`) says to post this acknowledgement before creating the Managed Agents session, not after it.